`Budget` in the C# and Go SDKs, `budget` in the API, is an optional spending cap on a Claude Managed Agents (beta) scheduled deployment, which starts agent sessions on a cron schedule. The cap is copied onto every session the deployment starts, and a session pauses with `budget_reached` when its own list cost reaches it. Nothing is added up across runs. Amounts are in cents, so `"2000"` lets each individual run spend up to about $20 USD.